# Which Claude Desktop version to deploy before moving to the Enterprise Admin Console

Automatic import is the Claude Desktop feature that copies users' earlier work on the device so it appears under an Enterprise Admin Console organization. With it turned on, the installed version determines how much carries over. Pick the version by what your users have.

**5.11492.0 or later is the baseline.** These versions migrate in the background and keep the originals, so plan for migrated sessions to occupy disk space twice. The baseline covers, among other items:

- projects, including descriptions, folders, and sidebar pins
- live artifacts (interactive pages) along with their earlier versions
- sessions that users imported from a Claude Desktop export or from a folder
- the projects and scheduled tasks of an export imported with **Import as my own**

**Choose 7.37095.0 or later if users have designs or slide decks.** Those two kinds of item need this version. Also turn on Design and Slides in the console.

**Choose 20.10192.0 or later if users turned off or removed plugins that your organization installs automatically.** From this version on, those choices carry over. An earlier version installs the plugins and turns them on again.

**Choose 20.12914.0 or later if users restricted tools.** It preserves their choices to turn off tools and connectors, or to have Claude ask before it uses a tool. On some earlier versions, these tools are on again after the move. One exception applies even on 20.12914.0 or later: the choices don't carry over to a connector that has a different name in your organization.